Poptin (팝틴) appears in the Claude marketplace listing for Automations.app's Cafe24 sales and conversion plugin with a condition attached. The listing says: "팝틴은 필요한 경우에만 선택 사항으로 안내합니다." In English, Poptin is suggested only when it is needed, and then as an optional choice. The plugin, "카페24 매출·전환율 개선 스킬 - Automations.app," is a set of 10 Korean skills for Cafe24 (카페24) shopping malls.